The `oversized_image` setting, when given the value `"error"` on an embedded image block, is honored by the Claude API's token counting endpoint. `messages/count_tokens` rejects such a block at count time exactly as the Messages API would reject it. Counting and message creation therefore behave alike for image blocks that set `"oversized_image": "error"`.